An IT support specialist is setting up Claude Code on an office network where traffic passes through a proxy. A few internal hosts have to be reached directly, and one employee's login shell setup is getting in the way of commands.

Claude Code 1.0.93 added support for the `NO_PROXY` environment variable, which bypasses the proxy for specified hostnames and IPs. She lists the internal hosts there. For the shell, version 1.0.124 added `CLAUDE_BASH_NO_LOGIN`, which skips the login shell for BashTool when set to 1 or true:

```bash
CLAUDE_BASH_NO_LOGIN=1 claude
```

Her Windows users get one more tip from 1.0.93: the alt + v shortcut pastes images from the clipboard.